Three situations look alike to an app refreshing tokens in the Sign in with Claude beta: the refresh token expired, the refresh token was replaced, or the user unlinked the app. A developer shouldn't conclude from the failure that the user chose to disconnect, since an old token fails identically. Each of these cases produces the error `invalid_grant`, after which the app treats the user as signed out.